**Where Pave, Radford and Levels.fyi fit**

Pave, Radford and Levels.fyi appear together as connector options in Anthropic's `human-resources` plugin, found in the knowledge-work-plugins repository on GitHub. The plugin does not come with an MCP server for any of the three, as their category is one where nothing is pre-configured. That category is compensation data, written in the plugin's files with the placeholder `~~compensation data`.